**Choosing an AWS KMS key for a Workspace on Claude Platform on AWS**

An organization that brings its own AWS KMS key to a Workspace on Claude Platform on AWS needs a single-Region key located in the Workspace's Region. Where the key sits outside the Workspace's AWS account, the only way to attach it is an update to an active Workspace. On this platform the key is identified by its ARN, which is the value of the Workspace's `external_key_id`, an attribute shown by the Anthropic Terraform provider's `anthropic_workspace` data source.